**A colleague and I both tried listing plugins for our own orgs. She got a 400 and I got a 404. Why different errors?**

They likely point to different causes. The Plugins API is available to Claude Enterprise organizations only. If her `400` says `this endpoint is not supported for this organization type`, she called from an organization that is not a Claude Enterprise one, such as a Claude Platform (Claude Console) organization.

Your `404` can mean that the API is not enabled for your organization. In that case the endpoints read as nonexistent. A missing resource returns `404` too, so the status alone doesn't distinguish a disabled API from something that isn't found.